**Choosing where to set up a recurring Claude job: group DM or channel**

If several people in a Slack group direct message ask Claude for a daily summary, every run of that summary appears in the same group conversation and nowhere else. A team that wants the results in a channel should therefore set the job up from the channel where they should post. This restriction is how Claude Tag handles a group DM routine, a standing job created in a group DM: output is confined to that group DM.